A hackathon organizer is bringing mentors into the event's Claude Console organization. The mentor list changes daily, so she wants a small tool that sends invitations, shows where they stand, and withdraws those no longer wanted.

The Admin API's Python SDK groups all three operations under `client.organization.invites`:

```python
client = anthropic.Anthropic()

client.organization.invites.create(email="user@example.com", role="developer")

for invite in client.organization.invites.list(limit=10):
    print(f"{invite.id}: {invite.email} ({invite.status})")

deleted_invite = client.organization.invites.delete("invite_015gWxHNr6h6TdRPZTmuCGnn")
print(deleted_invite.id)
```

`create` takes an email and a role. `list` returns pending, accepted, and expired invites. `delete` takes an `invite_...` ID and returns an object with that `id`.

The credential matters. Inviting a member is a sensitive action, and by default a Claude Console organization accepts only an access token with the `org:admin` scope for it. She exports that token as `ANTHROPIC_AUTH_TOKEN` and unsets `ANTHROPIC_API_KEY`.